For a debate-club app, a developer is assembling reading packs on how AI companies release their models. Her pack on Claude Fable 5.1 and Claude Mythos 5.1 has a slot for safety test results and another for what the company decided about putting the models out. She has filled the first slot and assumes the second needs a different document.

One document fills both. The joint system card for Claude Fable 5.1 and Claude Mythos 5.1, published at https://www.anthropic.com/claude-fable-5-1-mythos-5-1-system-card, records the deployment decisions for the two models as well as their safety evaluations.

The pair suits her topic because access differs. Claude Fable 5.1 is a legacy model that is still available on the Claude API and other platforms. Claude Mythos 5.1 has the same capabilities but is offered only to organizations verified through Anthropic's verification programs.